**Local vs. remote GitHub connector: Enterprise Server support and tool controls**

The local GitHub connector in Claude Desktop on third-party inference supports GitHub Enterprise Server once its `host` field is set. It also gives admins three ways to shape the tools Claude gets: `toolsets`, `readOnly`, and the per-tool `toolPolicy`. The remote GitHub connector, hosted on GitHub's infrastructure, is narrower on both counts. It works with github.com only, so Enterprise Server is unavailable through it, and per-tool `toolPolicy` is its only control over the tool surface.